A backend developer wants Claude to rename one function across forty files without a separate round trip for every edit. Her Claude Code install is months old, and she isn't sure it's recent enough.

The feature she wants is Code Mode, an experimental, off-by-default part of Claude Code in which Claude writes JavaScript that makes several tool calls in one step. Her first move is a version check, followed by an update if the number is too low:

```bash
claude --version
claude update
```

Code Mode needs v2.1.323 or later, and some setups need more, such as v2.1.331 with a cloud provider. If she is on the `stable` release channel and the update stops short of the version she needs, she can wait for `stable` to catch up or switch to the `latest` channel.